Priya maintains internal tooling for a logistics company and is writing a Claude Code plugin. Her cluster guidance is drafted, but she isn't sure how to label the file so that it states when it applies.

Anthropic's anthropics/claude-plugins-official repository has a worked model. The advanced plugin example, in the plugin-structure skill of the plugin-dev plugin, describes a sample plugin called enterprise-devops. One of its files is `skills/kubernetes-ops/SKILL.md`, and its frontmatter (the header block at the top of the file) gives a name, a version and a description that lists the tasks the skill is for:

```markdown
---
name: Kubernetes Operations
description: This skill should be used when deploying to Kubernetes, managing K8s resources, troubleshooting cluster issues, configuring ingress/services, scaling deployments, or working with Kubernetes manifests. Provides comprehensive Kubernetes operational knowledge and best practices.
version: 2.0.0
---
```

Priya can follow that shape: open with "This skill should be used when" and name her own tasks.